**If I add a credential to a Claude Tag Bundle, Claude only gets GET requests by default, correct? And what do I have to send?**

There is no such default. Claude can use a Claude Tag Bundle credential with every HTTP method. The credential also applies to every path on its hosts, unless you narrow it by sending path prefixes.

To add one through the Claude Tag API (beta, Claude Enterprise organizations only), send three things: a name, the hosts of the outside service, and an `auth` object carrying the secret. The C# and Go SDKs spell that object `Auth`. In the Python SDK, the name goes in `display_name` and the hosts go in `allowed_hosts`.